**Q: A colleague told me the privacy-legal plugin's Privacy Currency Watch names only about a dozen states with comprehensive privacy laws. True?**

No, the count is 20. As of May 2026, the Privacy Currency Watch in the privacy-legal plugin of Anthropic's claude-for-legal repository listed these US states as having comprehensive privacy laws in force or imminent: California (CCPA/CPRA), Virginia, Colorado, Connecticut, Utah, Iowa, Indiana, Tennessee, Montana, Oregon, Texas, Florida, Delaware, New Hampshire, New Jersey, Kentucky, Maryland, Minnesota, Nebraska and Rhode Island. Because the list mixes laws in force with imminent ones, it does not settle effective dates. The file notes that "The map grows every year" and sends readers to the IAPP state law tracker for current effective dates and the most recent additions.